**Faster dashboard loading and version rollback**

Dashboards in Claude used to reload each time they were loaded. Anthropic added caching for faster loading, with a refresh cadence that can be chosen separately for each dashboard. For following edits over time, tracked changes show who made them and allow a return to a specific version. Both features are part of Claude Data, the name Claude Dashboards took at general availability on November 10, 2026.